A graduate student in chemistry is considering an add-on that would let an agent text her when a long data-cleaning job finishes. On its marketplace page she sees two entries whose names differ only in a capital letter, and she cannot tell whether one is a duplicate.

They are separate items, and the CallMeMCP Phone plugin in the Claude marketplace includes both. The first, written Callmemcp, connects to callmemcp.com, where the plugin's MCP is hosted. The second, written callmemcp in lowercase, calls or texts the user's own phone through CallMeMCP when the user asks for it, and it uses the callmemcp MCP tools to do so. One entry is the connection to the site, and the other handles reaching her phone. The plugin also needs the /call-me app from callmemcp.com.